`AnalyticsConnectorOfficeMetrics` and `AnalyticsConnectorOfficeProductMetrics` are two objects in the Claude platform's organization Analytics API, and both report Office Agent activity metrics for a single connector on a given day. They differ in scope. `AnalyticsConnectorOfficeMetrics` gives the metrics broken out by Office product, whereas `AnalyticsConnectorOfficeProductMetrics` gives the metrics within one Office product.